**Do I have to configure an organization and workspace on my own server?**

*Complete beginner here. I'm creating an agent on self-hosted Claude Managed Agents, and the `ant` CLI complained that it `could not determine the organization and workspace`. Did I skip a setup step?*

You skipped nothing. When `ant apply` runs against your own server, it prints that warning first, together with a `404` error, and then it goes on to create the agent. The message is expected on a self-hosted server. For example, this command shows the warning and still creates the agent that the file describes:

```bash
ant apply --yes quickstart-agent.md
```

To see the result for yourself, list the agents with `ant beta:agents list` and look for the name in your file's frontmatter, such as `Quickstart agent`.